Support staff at a software vendor say Claude's answers in Slack run long. The team's tooling developer wants a minimal block of configuration that turns Claude on and asks for shorter replies.

The Anthropic Terraform provider's documentation gives this example for the `anthropic_beta_claude_tag_slack_workspace` resource:

```terraform
resource "anthropic_beta_claude_tag_slack_workspace" "example_beta_claude_tag_slack_workspace" {
  id = "slws_01Hq8TzW5mKc2YbX7vNd4RfJ"
  settings = {
    enabled      = true
    instructions = "Keep replies short."
  }
}
```

The pattern is a workspace identifier plus a `settings` object. The `id` shown is a sample, so he substitutes his own workspace's `slws_` identifier. `enabled = true` says Claude is on, and `instructions` carries instructions for Claude. Because the example names only two settings, applying it as written clears any stored `model`, `environment_id` or `guest_policy`, so he adds whichever of those he wants to keep.